**Where to learn who sees tunnel traffic**

The boundary that data crosses on its way to a privately hosted Model Context Protocol (MCP) server, and the subprocessor involved, are both described under the Security model heading of Anthropic's "MCP tunnels on Claude Platform" page. There a reader finds, for example, that Cloudflare cannot read MCP payloads but does receive connection metadata such as timing and byte-volume. The feature being described is MCP tunnels. It is a research preview, which is the detail given beside its ineligibility for zero data retention (ZDR).